One container is still writing files, although the map-tile agent at a hiking-trail app reached `paused` a while ago. The developer who found it wants a short list of explanations to work through.

On a self-hosted Claude Managed Agents server, a sandbox can outlast `paused` in three cases:

- The sandbox's session is terminated, archived or deleted.
- The sandbox's worker lost contact with the server.
- Someone force-stopped its work item, and code inside the sandbox can do that.

He starts with the first case by listing sessions in the Python SDK with `client.beta.sessions.list(agent_id=agent.id, include_archived=True)`, as an administrator so that all of them appear. The third case matters most if he distrusts the sandbox, since its own code could be responsible. The `paused` status reflects only the server's records of the agent's sessions, so he may need to stop this sandbox himself.